# Briefing for Maintainers: Fork Pull Requests and Claude Code Action

**Subject.** Claude Code Action (GitHub repository anthropics/claude-code-action) lets Claude work on issues and pull requests (PRs). This briefing covers what applies when a PR comes from a fork.

**Prerequisite.** The action handles a fork PR only when `allow_fork_prs` is set to `true`.

**Where commits go.** By default, Claude's pushes are confined to the branch it was set up on. For an issue or a closed PR that is a new branch, and for an open PR it is the PR's branch. A fork PR is set up on a `pr-N` branch inside your repository, and the contributor's branch on the fork is not updated.

**Warning.** The documentation tells maintainers to keep the `pr-N` branch out of CI that holds secrets.

**Reviews and approvals.** Claude cannot submit a formal GitHub PR review. It also cannot approve a pull request, a limit that the documentation attributes to security reasons.

**How firm the limits are.** Pushing to other branches, submitting reviews and approving PRs all appear under the heading "What Claude Cannot Do". According to the documentation, the action does not give Claude tools for these operations. The default permission behavior, called auto mode, still lets a tool call outside your allow rules run when the safety review passes it. Maintainers who want the allow rules enforced as a strict list should use `--permission-mode acceptEdits`.